The `matter-update` skill of the claude-for-legal litigation-legal plugin gives Claude a fixed sequence. Claude first confirms that the matter's slug, its identifier, exists both in the `matters/` folder under `~/.claude/plugins/config/claude-for-legal/litigation-legal/` and in `_log.yaml`. It then prompts for the event type, the date, a summary and any log field updates. Next it appends a dated entry to `matters/[slug]/history.md`, updates `_log.yaml` by setting `last_updated` to today and applying the field changes, and finally confirms.